Sorting a Claude Code plugin's commands by category can be done with subdirectories, each containing Markdown command files and each named in the manifest. Three such categories, `ci`, `monitoring` and `admin`, appear under `commands/` in the enterprise-devops sample from the advanced example of plugin-dev's plugin-structure skill in Anthropic's anthropics/claude-plugins-official repository. Its `plugin.json` names all three folders in an array:

```json
"commands": ["./commands/ci", "./commands/monitoring", "./commands/admin"]
```